"Prompting best practices" is the living reference for prompting Claude. This page in the Claude documentation covers all prompting techniques, from clarity and examples to XML structuring, role prompting, thinking, and prompt chaining. It also holds model-specific tuning guidance for Claude's latest models. Anthropic recommends it as the starting point for learning how to prompt engineer.